Yusuf was moved into his startup's developers group in the Identity Provider this morning, yet Claude Console still treats him as a User, however often he refreshes the page.

When roles come from group mappings (Identity Provider groups matched to roles in a Claude or Claude Console organization), the way a change takes effect depends on the provisioning mode. His startup uses just-in-time (JIT) provisioning, available for Team plans, Enterprise plans and Console organizations. Under JIT, Yusuf has to log out and log back in before the new role applies.

SCIM directory sync works differently: clicking "Sync" prompts an immediate sync, or the organization can wait for the automatic sync cycle. SCIM is limited to Enterprise plans and to Console organizations with their own parent organization or an Enterprise parent. With Microsoft Entra, SCIM changes are pushed only every 40 minutes.